A developer improving a Claude-based podcast summarizer doubts one round's big gain: a model grades the summaries, and the prompt edit was tiny. She has been keeping such doubts on a sticky note, which colleagues reading the results never see.

In the Claude API skill's hill-climbing workflow (`/claude-api hillclimb`), where each round tests a new variant against a fixed eval, the concern goes in that round's `summary.json` as a one-line string named `suspicious`:

```json
"suspicious": "Judge may be rewarding the new bullet format."
```

Storing it there keeps the concern attached to the variant it describes. The full report viewer, built by `build-report.mjs`, shows it as a warning badge. The note accompanies a hand spot-check of several outputs, which establishes whether the judge is rewarding a surface pattern.